A finished knowledge base draft may still need more work: a version at another technical depth for a different audience, an internal-only edition carrying extra technical detail, a companion piece (a how-to paired with a troubleshooting guide, for instance), or a check for a similar article already in the knowledge base. Claude is told to offer these four options after generating an article with `/kb-article`, a skill in Anthropic's customer-support plugin.